**Q: What information would Claude draw on to build an investment proposal for one specific client, and what comes out the other end?**

Anthropic's financial services guide to building autonomous AI agents describes personalized investment strategies as market analysis combined with a client's individual circumstances. Claude agents integrate three inputs to generate customized proposals: client data from CRM systems, market feeds delivered via AWS Data Exchange, and macroeconomic indicators.

On the output side, the guide says the system explains complex concepts in accessible language. It also automatically generates client-ready reports containing clear reasoning, backtested performance and risk scenarios. The guide's motivation is that not every client gets access to a firm's best advisors, and it positions agents as a way to deliver institutional-quality advice at scale.